**Logging a tool call from TypeScript without touching stdout**

A local Model Context Protocol (MCP) server on stdio should keep log messages off stdout, since they interfere with protocol operation there, and send them to stderr. In TypeScript, with `McpServer` from `@modelcontextprotocol/server`, the `fetch_report` handler below notes which report it is fetching and then returns text content. The call that produces the stderr line is `console.error`.

```typescript
import { McpServer } from "@modelcontextprotocol/server";
import { z } from "zod";

const server = new McpServer({ name: "reports", version: "1.0.0" });

server.registerTool(
  "fetch_report",
  {
    description: "Fetch a report by id.",
    inputSchema: z.object({ reportId: z.string() }),
  },
  async ({ reportId }) => {
    console.error(`Fetching report ${reportId}`);
    return {
      content: [{ type: "text", text: `Report ${reportId} is ready.` }],
    };
  },
);
```